`max` effort on Claude Fable 5.2 has two intended uses: finding out the model's ceiling, and handling the rare task where neither time nor tokens matter. One step below, `xhigh` suits the hardest long-running coding and agentic work, on the condition that you've measured a gain from it. Effort controls thinking depth, and both levels sit above `high`, which is the API default and the recommended starting level.